**I've done dozens of cases and I keep solving them the same way. Can Claude shake me out of that?**

Yes. After working a consulting case with Claude, follow up by asking for other valid approaches to the same problem. A prompt like this does it:

```
What would a different but equally strong approach look like? Show me an
alternative analytical path I could have taken.
```

Claude then describes another way to solve the case you just finished. Comparing that route with your own helps you spot gaps in your methodology, and it adds to your analytical toolkit because you see new methods applied to a case you already know.